**Migration to AWS: what the plugin does**

Migration to AWS, identified as `migration-to-aws`, is a no-cost plugin listed in the Claude plugin marketplace on claude.com. It assesses three things about a user's current cloud provider: usage, geography and billing data. From these it estimates and compares Amazon Web Services (AWS) services and pricing. The outcome is a recommendation, which can be either to migrate to AWS or to continue with the current provider. According to its marketplace listing, the plugin supports migrations from two providers, Google Cloud Platform (GCP) and Heroku.

For a move from GCP to AWS, the work starts from infrastructure already defined in Terraform files. The plugin analyzes those Terraform-defined GCP resources and maps them to AWS equivalents, following what the listing calls a re-platform strategy. It then estimates costs with live AWS pricing data and produces a detailed execution plan that includes risk mitigation and rollback strategies.

This GCP-to-AWS work is arranged as a structured workflow of five phases, taken in this order: Discover, Clarify, Design, Estimate and Execute.

To improve accuracy, the plugin connects to two MCP servers, which serve as its sources of AWS information. The first, AWS Pricing, provides real-time cost data and has an offline fallback. The second, AWS Knowledge, provides service documentation, regional availability and architecture best practices.